**Q: I submitted my plugin to Anthropic's directory and clicked past the webhook prompt. Did I miss my chance to set it up?**

No, you can do it later. Open the plugin from **Submissions** in the developer portal at claude.ai/directory/manage, go to the **Settings** tab, and select **Set up** under **Updates**.

The prompt you skipped was **Set up push updates**, which the **Plugin submitted for review** page offers when you keep **GitHub push webhook** as the way new versions reach the directory. Whichever route you take, setting up the webhook requires admin access to the repository on GitHub. The directory also checks the tracked branch or tag for new commits on a schedule.